PopHIVE Public Health Data, a plugin in the Claude marketplace, includes data on childhood immunization. Its listing credits that immunization data to two sources, CDC NIS and Epic Cosmos. Childhood immunization is one part of the plugin's wider access to PopHIVE's public health datasets, which come from Yale School of Public Health.